Tier 3, the recurring class of preserved-thinking breaks on the Claude API, has four causes: tail-kept compaction, background compaction, rolling truncation, and a pinned document rewritten every turn. In background compaction, a second request writes the summary while the session continues, and the summary is then swapped in. All four change content that precedes `thinking` blocks, which invalidates those blocks on models such as Claude Fable 5.1. The loss recurs on every conversation that reaches the cause, so the drops should be measured before deciding.